**I'm the AWS admin, and product wants us to become an Enterprise Frontier Safeguards platform on Amazon Bedrock. What do they need from my side specifically?**

Prepare a CLI, a role and an account:

- AWS CLI at version 2.42.0 or later.
- A role whose permissions include `sts:GetWebIdentityToken` and `sts:TagGetWebIdentityToken`.
- An AWS account for your customers' traffic.

The account needs the most care. Don't pick one that has Enterprise Frontier Safeguards (EFS) for your company's own traffic, and don't pick one that has zero data retention. The platform setup turns off EFS and Enterprise Data Controls for the account, and that change could end its zero data retention as well.